**New admin here. What controls how many times Claude Code Review looks at a pull request?**

Each repository has a setting called **Review runs**, with three options:

* **Once after PR creation**: Claude reviews the pull request when it's opened, when it's reopened, or when it's marked ready for review.
* **After every push**: every push triggers a review, so the cost is multiplied by the number of pushes.
* **Manual (@claude review)**: neither opening a pull request nor pushing to it starts a review.

The setting is the baseline, and some things adjust the count: comment commands such as `@claude review`, the skipping of drafts and fork pull requests by automatic reviews, and a Claude Approvals policy file in the repository.